For one experiment, the author of a birdwatching log assistant needs to do two things in the same Claude call: send a setting that the Rust library doesn't list, and then see whether the reply carries a matching new value.

The Anthropic Rust SDK, currently in beta, handles both halves. First run `cargo add serde_json`. Then attach the parameter with `extra_field()`, make the normal call, and convert the typed message to JSON:

```rust
let params = params.extra_field("new_parameter", true);
let message = client.messages().create(params).await?;
let fields = serde_json::to_value(&message)?;
println!("{}", fields["new_field"]);
```

Here `new_parameter` and `new_field` stand in for the real names. One detail matters when reading the output: if the response has no such field, the lookup gives null. A printed `null` therefore tells the developer that the field was absent from this response.